Marta's generator rewrote dozens of files deep inside her Claude Code plugin's folder, yet the plugin version stayed the same. Her marketplace entry uses a `command` plugin source, a shell command that prints the plugin directory's path, and it is set to `"mode": "link"` so that Claude Code loads the files in place.

Link mode doesn't hash file contents. Claude Code derives the version from the printed directory's real path and its top-level entries, not from the files inside them. Edits under an unchanged `skills/` folder at an unchanged path therefore don't produce a new version.

To signal new content, the command should print a different path, for example `/opt/exports/build-42` after `/opt/exports/build-41`. The path is allowed to differ between runs. In `copy` mode, by contrast, the version comes from a hash of the copied files.